Sharing dictation recordings is an optional choice for people who use dictation in Claude for iOS or Android on the Free, Pro, Max, and Ultra plans. These users can choose to share their recordings with Anthropic to help improve both dictation and voice mode, the full spoken conversation feature. Under the default behavior, the audio is deleted after it is converted to text.